Last month a junior sourcing analyst sent a cold email to a founder whom a senior partner had known for years. Now the analyst, Theo, wants a routine that finds companies, checks for prior contact, and only then produces an email.

The deal-sourcing skill in the Private Equity plugin for Claude runs a PE (private equity) deal sourcing workflow with those parts. It discovers target companies, checks the CRM (the firm's customer relationship management system) for existing relationships, and drafts personalized founder outreach emails. The CRM check is the step that addresses Theo's mistake, since it looks for relationships the firm has already recorded.

The plugin's listing suggests using the skill when sourcing new deals, and offers this example prompt: "Source acquisition targets in the healthcare IT space with $20-50M revenue".